A newly hired head of contracts at a medical equipment distributor has just added a contract review plugin to Claude. It does not yet know how her team handles commercial agreements, and she wonders what to do first.

With the Commercial Legal plugin, the starting point is the cold-start-interview component. Its listing in the Claude marketplace says to use it on first use of the plugin. It runs an interview to learn the user's commercial contracts practice, and then writes the team practice profile, the record of how that team works.

She runs the interview at the start and answers questions about her practice. If a single item in the profile needs changing later, she does not have to repeat it: the plugin's customize component changes one thing without re-running the whole cold-start interview.